**I'm new to remote MCP servers. Signing in from Claude Code gave me "OAuth callback port is already in use". Why does logging in to a remote server need a port on my own machine?**

When you sign in to a remote MCP server with OAuth, Claude Code starts a local listener on your machine to receive the sign-in callback. That listener needs a port. If another process holds the port, the sign-in fails with `OAuth callback port <port> is already in use — another process may be holding it`.

The conflict mostly shows up when you've fixed the callback port, either through the `MCP_OAUTH_CALLBACK_PORT` variable or with `--callback-port`. Without a fixed port, Claude Code picks an available one.